# Briefing for a team lead: Claude Mythos access, limits and price

**The request.** An engineer has asked to use Claude Mythos 5.2. These notes cover what that involves.

**Who can use it.** Claude Mythos 5.2, Claude Mythos 5.1 and Claude Mythos 5 are limited-access models. Only organizations verified through one of Anthropic's verification programs can use them, and the Cyber Verification Program is one such program. Requesting access means applying to the program that covers the organization's use case.

**Token limits.** Every Mythos model and every Claude Fable model has a 1M-token context window and 128K max output, so Mythos brings no extra room compared with Fable.

**Price.** Rates are stated per MTok, meaning per million tokens. Mythos base prices mirror Fable's, version by version:

- Mythos 5.2 and Fable 5.2: $8 input, $40 output.
- Mythos 5.1 and Fable 5.1: $10 input, $50 output.
- Mythos 5 and Fable 5: $10 input, $50 output.

A request with 500K input tokens and 50K output tokens would cost $4 plus $2, or $6, at base rates on either 5.2 model.

**Where that sits in the lineup.** Claude Fable 5.2 has the highest base price of the four latest models. Claude Opus 5.6 costs half as much at $4 input and $20 output, Claude Sonnet 5.6 halves that again at $2 and $10, and Claude Haiku 5.5 starts from $0.10 input and from $0.50 output.